**One project, two lengths of AI disclosure**

A slide deck for executives and a full internal report call for different amounts of detail about how AI was used. The deck needs 2-3 sentences covering the essentials, while the report has room for 2-3 paragraphs that spell out how the work was reviewed. You can get both by asking the AI tool that is helping you write, Claude for example, to produce two versions. The text being resized is the AI diligence statement, the part of a deliverable that explains what AI did, what you did, and how you verified the result.